SEP-1024 (created 2025-07-22) requires implementation work from Model Context Protocol (MCP) clients: they must update their local server installation flows to comply with its consent requirements. Clients can make these changes in new versions without breaking existing functionality. The visible effect for users is that consent dialogs appear where none existed before. As SEP-1024 is a Final, historical record, the current MCP specification and changelog are the authority on what clients must do now.